A business analyst, Amara, was asked to check questionable rules found in a legacy loan system. Her manager wants to know how many she still has to decide, whether the plan is approved, and whether security work has produced anything.

In the Code Modernization plugin for Claude Code, three stages hold these answers, and the `modernize-status` command checks each. The review stage's `RULE_REVIEWS.json` shows how many flagged rules a person has decided, as confirmed, wrong or needs discussion, and how many are still open. The brief stage's `MODERNIZATION_BRIEF.md` carries an approval block, and the command checks whether it is signed. The harden stage has two artifacts, `SECURITY_FINDINGS.md` and `security_remediation.patch`. One status run gives the manager all three answers.